**Editing exercise: shortening a Claude Fable 5.1 agent prompt safely**

An agent's system prompt contains both blocks recommended for stopping Claude Fable 5.1 from ending turns before the work is done: the autonomy block and the block headed "# Delivering work". The team wants a shorter prompt and also wants the agent to confirm before sending email. Evaluate three proposed edits.

**Edit A: remove "Delivering work".** This is the right cut when length must be limited. Using both blocks is the recommendation, but the autonomy block by itself keeps most of the effect.

**Edit B: compress the autonomy opening to "Work independently."** Reject it. The opening tells the model that the user isn't watching, and much of the block's influence comes from that statement, so it should stay as written.

**Edit C: add the email rule.** Accept it as a separate sentence after the opening. The third line here is the team's addition:

```text
You are operating autonomously.
The user is not watching in real time and cannot answer questions mid-task, so asking 'Want me to…?' or 'Shall I…?' will block the work.
Stop and get confirmation before sending any email.
```

The rest of the block follows unchanged, including this paragraph:

```text
Before ending your turn, check your last paragraph. If it is a plan, an analysis, a question, a list of next steps, or a promise about work you have not done ('I'll…', 'let me know when…'), do that work now with tool calls.
```

After editing, run the agent on some of your vaguer requests. The autonomy block can make Claude Fable 5.1 less inclined to ask what an ambiguous request means, and that trade-off needs checking on your own tasks.